An engineer building a podcast-editing service is sketching the settings screen where a studio chooses to have Claude usage charged to its own company. His first draft is a custom form, and he is unsure where the studio's consent should be collected.

In Linked billing, a feature of Claude Platform OAuth (beta) that lets customers pay through their own Claude organization, approval happens on Claude's page. The product shows a "Link your Claude organization" button. When a user at the studio clicks it, the browser sends the click to the product's back end. The back end redirects the browser to Claude's approval page on `auth.claude.com`, where the person signs in and approves the app. Approval requires the Admin or Billing role in the studio's Claude organization. The engineer builds the button and the redirect.